Making a plugin stop loading for Claude in Slack requires removing it everywhere it was added, and even then an already-running session might keep it. Restricting the plugin to a group of members or marking it `not_available` in its installation settings may not be enough. The plugin can keep loading while it remains in a Claude Tag Bundle, whose plugin list is editable with the Claude Tag API, a beta for Claude Enterprise organizations only.